**Q: Am I right that a name is all I need to create an Anthropic service account in Terraform?**

Yes. A minimal configuration for the `anthropic_service_account` resource in the Anthropic Terraform provider contains a name and nothing else. The documentation's example is:

```terraform
resource "anthropic_service_account" "example_service_account" {
  name = "ci-deploy-bot"
}
```

The value `ci-deploy-bot` is only a sample, so substitute your own name for this non-human identity. It has to be a slug of lowercase letters, digits and hyphens, and it must be unique within your organization. Everything else you can set is optional. If you leave those arguments out, `deletion_protection` defaults to `true` and `organization_role` defaults to `developer`.